# Decision guide: `"public"` or `"private"` for an MCP `cacheScope`

Model Context Protocol (MCP) proposal SEP-2549 (created 2026-04-09, status Final) defines a `cacheScope` field on cacheable results. The field controls who may cache a response. Its two values follow HTTP `Cache-Control: public` versus `Cache-Control: private`, applied at the level of the MCP protocol. The proposal records the design as accepted, and the current MCP specification holds the authoritative requirements.

The deciding question is whether the response contains user-specific data.

| Result | Choose | Why |
| - | - | - |
| A tool, prompt, or resource template list that is identical for all users | `"public"` | Nothing in it is specific to a user. |
| A list filtered differently for each user | `"private"` | Its contents vary per user. |
| A `resources/read` result that depends on the authenticated user | `"private"` | It holds that user's data. |

**What `"public"` permits.** Any client, shared gateway, or caching proxy MAY store the response and hand the stored copy to any user.

**What `"private"` restricts.** Only the client of the user who made the request MAY cache the response. A shared cache, such as a multi-tenant API gateway, MUST NOT serve it to a different user.

**Paginated lists get one decision.** A paginated result is one that includes `nextCursor`. Each page is cached independently and carries its own `ttlMs` (time-to-live in milliseconds), counted from the moment that page arrived, and a server MAY vary `ttlMs` from page to page. Scope has no such freedom: servers MUST apply the same `cacheScope` to every page of a given list request. If the first page of a `tools/list` response is `"private"`, all later pages of that request are treated as `"private"` as well.